**Is the ROADMAP.md file in anthropics/claude-code-action a ranked list of what gets built first?**

No. The document, titled "Claude Code GitHub Action Roadmap", says that its items are not necessarily in priority order, so an item's position tells you nothing firm about scheduling. The file lives in Anthropic's GitHub repository anthropics/claude-code-action and was written for the beta of the Claude Code GitHub Action, which brings Claude Code to GitHub pull requests and issues. Its purpose was to outline the path from that beta to `v1.0`. A closing note describes the roadmap as the maintainers' vision at the time for reaching `v1.0` and says it is subject to change based on user feedback and development priorities.